**Sending `tools` in an update is a full replacement**

`tools` holds an agent's toolsets and their per-tool entries; C# and Go call the field `Tools`. With Claude Managed Agents on Amazon Bedrock (beta), an agent update that includes this field swaps the old contents for whatever the request contains, with no merging. Everything worth keeping therefore has to be sent again. Entries that disable a tool need particular care: if one is missing from the update, the tool it turned off can become enabled.